Take four addresses that Claude might ask to open with the browser toolset (beta, Python and TypeScript SDKs). Under Anthropic's sample allowlist, `https://docs.example.com` passes because its host ends with `.example.com`. `https://notexample.com` fails, as it neither equals a listed name nor has the dot before one. `ftp://iana.org` fails because only `http` and `https` are accepted. `ABOUT:BLANK` passes, since `about:blank` is allowed in any case before the host and scheme tests. The listed names, `example.com` and `iana.org`, live in `ALLOWED_HOSTS`, and the sample is not meant as a production policy.